A data manager must prepare patient-by-patient records that an inspector could follow line by line. Section 9.4.8 of the clinical-trial-protocol skill, in Anthropic's life-sciences repository, has all individual participant data listed in appendices. The listings cover demographics, adverse events (AEs), concomitant medications, laboratory data, efficacy endpoints and protocol deviations. Serious adverse events (SAEs), AEs leading to discontinuation, and deaths each get a separate listing, and deaths come with narratives. The sort order is treatment group, then subject ID, then visit or date. The skill gives three purposes for the listings: they support the summary tables and analyses, they are available for regulatory inspection, and they allow individual participant patterns to be identified.